A plant geneticist opens a brand-new chat with Claude and notices that it already follows a consistent way of working before she has typed a single preference. She wonders whether a colleague set something up on her account, or whether Claude starts each conversation from nothing.

What she is seeing has a built-in explanation. Claude comes with a set of standing instructions, meaning instructions that apply without being retyped, called its system prompt. Anthropic writes the system prompt. It is part of Claude's context, the material Claude reads in order to reply, so it is present in every chat and is sent along with every message she sends. She does not have to add it herself, and she can read it if she wants to know what it says. Her own standing instructions, such as global instructions, are separate from it.